**`--output-format` in scripted Claude Code runs**

The `--output-format` flag has two values that are useful in scripts. With `json`, Claude Code returns a single result object for your script to parse. With `stream-json`, combined with `--verbose`, it streams events as they happen.

```bash
claude -p "prompt" --output-format json
claude -p "prompt" --output-format stream-json --verbose
```

The first command suits a script that only needs the result, and the second suits one that follows the run.